**Q: I'm reading through how the Claude for Financial Advisors plugin builds a saved portfolio for analytics. Can an account list some positions by weight and others by market value?**

No. Anthropic's portfolio-rebalance-review skill never mixes weights and market values within an account when it builds the saved portfolio for the analytics platform. Where weights are used, they are fractions summing to 1.0 against a per-account value. The skill also covers missing numbers. A figure that Step 1, the step that pulls performance and holdings, didn't gather is treated as a question for the advisor. The skill does not let Claude fill in such a number itself.